A math teacher who is about to teach a standard, or who just finished teaching it, may want to know what students are thinking and what to do about it. One to three targeted formative items can show this when their wrong answer choices (distractors) are drawn from documented student misconceptions and a teacher guide links each likely response to a specific next instructional step. That pairing of items and guide is called a Check for Understanding (CFU), and Anthropic's anthropics/k12-teacher-skills repository on GitHub provides a skill that builds it: `k12-check-for-understanding`.